**Q: I built my server against the 2025-06-18 MCP spec and could never tell where argument errors belonged. Was I misreading it?**

You weren't. SEP-1303, a Final Model Context Protocol (MCP) proposal created 2025-08-05, called the tool error-handling guidance in the 2025-06-18 specification ambiguous. That version said "Invalid arguments" should be a Protocol Error (a standard JSON-RPC error), while "Invalid input data" should be a Tool Execution Error (a tool result with `isError: true`).

According to the proposal, this ambiguity produced inconsistent implementations in which valuable error feedback was lost, because only Tool Execution Errors are forwarded to the model. SEP-1303 resolved it by placing all tool argument validation failures under Tool Execution Errors. It is now a historical record, so consult the current specification and its changelog for authoritative requirements.